**How fresh is the Candid data that Claude searches?**

*Where does the nonprofit information in Claude's Candid connector come from, and is it a one-time snapshot that goes stale?*

It is not a fixed snapshot, and the update pattern depends on the type of content. Organization data is updated regularly, drawing on IRS filings, official registrations, and direct input. Candid's knowledge base and news feed are updated continuously. That knowledge base holds research reports, training materials, blog posts, and curated daily news.

In practice, a question about a particular nonprofit draws on the regularly updated organization data, while a question about recent philanthropy trends draws on the continuously updated knowledge base. The Candid connector is in beta and is available on paid Claude plans.